High-capex businesses are harder to integrate, says S&P Global's tear-sheet skill in anthropics/financial-services, and so its Corporate Development tear sheet treats FCF Conversion (FCF/EBITDA, free cash flow over EBITDA) as an indicator of integration complexity. An acquirer also wants to know whether a target's worth rests on IP or on services. For that question the skill points to R&D intensity, and the tear sheet's Financial Summary includes a row for R&D as % of Revenue.